A researcher has just received a new vendor dataset and wants to know whether it holds a tradable idea. Before trusting any result, she needs to know the data itself is sound.

Anthropic's guide "The AI Investment Firm" describes a signal-exploration workflow in which Claude Code, running inside the research codebase, puts that question first. At the start of a session, Claude checks the new dataset for gaps, for survivorship, and for point-in-time integrity, meaning the values reflect what was known on each date. Only then does it move on. It explores feature-engineering ideas, codes the signal, writes the data-quality checks, and runs the backtest on historical data. It finishes by reporting three figures in the tear sheet, the performance summary: Sharpe, a risk-adjusted return measure; drawdown, the fall from a peak; and turnover, how much the portfolio trades.